**New to hooks here. I made my Claude Code `SessionStart` hook exit 2 when setup checks fail, hoping to abort the session, but it started anyway. Where does my error go?**

`SessionStart` can't be blocked. Exit code 2 only shows stderr to the user, and the same is true for `SessionEnd`, `SubagentStart`, `CwdChanged`, `FileChanged`, `PostCompact`, and `PostModelSwitch`.

When a `SessionStart`, `SubagentStart`, or `PostModelSwitch` hook exits 2, the session or subagent proceeds. If the hook is synchronous, meaning it doesn't run in the background, its stderr appears in the terminal transcript under a `<hook name> hook failed` notice. For `SubagentStart`, look for that notice in the subagent's transcript.